Two questions stay open even when your own bucket keeps receiving new objects under the Enterprise Frontier Safeguards (EFS) beta. The first is whether Transcripts and Safety Cases are being delivered. The second arises if some other workspace was already writing to the bucket: has the storage change for the workspace you just switched taken effect? Put that second question to your Anthropic account team before you send real traffic. What the new objects do confirm is the arrival of Sealed Safety Data, which goes under `slab/`.